Creating a session and starting its agent loop can happen in a single call in Claude Managed Agents (beta). The developer attaches between 1 and 50 events to the create request, the platform processes them in list order, and the new session is already `running` with no further request needed. Attaching zero events gives the same result as not using the option. The field that carries these events is `initial_events`.